**So the DCF valuation itself gets done in Task 2 of initiating-coverage, as part of the financial model?**

Not quite. Task 2 (Financial Modeling) prepares the inputs, and the valuation is done in Task 3. In the initiating-coverage skill, part of the equity-research plugin in Anthropic's anthropics/financial-services repository, Step 7 of Task 2 tells Claude to build a DCF Inputs tab, where DCF stands for discounted cash flow. Its stated purpose is to prepare inputs for valuation in Task 3. The template for this tab covers only the five projection years, 2025E through 2029E, without the actual-year columns that the balance sheet template carries.